A Claude Enterprise admin who wants to cap how much an individual member spends, trace which level a member's cap comes from, or act on a member's request for more room should use the Spend Limits API. An admin who instead wants a report of usage and cost, broken down by user or by time bucket, should turn to the Analytics APIs or the Usage and Cost Analytics API, which are the APIs meant for reporting.